**`user_profile_required` (Claude API error)**

`user_profile_required` is a Claude API error code that comes with HTTP status 400. It is returned when a request sets `billing_policy.bill_to` to `"user_profile"` but names no user profile. A user profile is the record that a platform registers for one of its end customers. The remedy is to name the profile to bill in the `anthropic-user-profile-id` header.

```
error_code: "user_profile_required"
details: UserProfileRequiredErrorDetails
```